Two to three years is the default NDA term, extending to as much as 5 years for trade secrets, when an organization has no NDA playbook (its own screening criteria) set up. Among the other defaults, obligations must be mutual unless the organization is only disclosing, non-solicitation and non-compete provisions are not accepted, any residuals clause must be absent or narrowly scoped, and governing law should be in a reasonable commercial jurisdiction. Claude must state clearly that these market-standard defaults are being applied, under the triage-nda skill of the Legal plugin in Anthropic's knowledge-work-plugins repository.